Before any flight plan is drafted, a drone-photography booking app should check wind conditions. The developer wants Claude's script to be forced to call the wind tool, so she names it in `tool_choice`. The response is an HTTP 400.

Her tool was set up for programmatic tool calling, where Claude's code calls tools in a code execution container (`code_execution_20260120` or later):

```json
"allowed_callers": ["code_execution_20260120"]
```

The Claude API requires any tool named in `tool_choice` to have `"direct"` in its `allowed_callers`. Without it, the request is rejected with `invalid_request_error`. The underlying goal is also out of reach this way, because `tool_choice` cannot force a programmatic call of a specific tool. Adding `"direct"` clears the error, and removing the tool from `tool_choice` lets Claude call it from code.